Reading, changing and removing one particular environment in Claude Managed Agents (beta) all use the same URL, and the HTTP method tells the operations apart. A fetch is a `GET`, an edit is a `POST`, and a removal is a `DELETE`, which answers with status 204. An edit affects new containers only, not sessions that already exist. The shared path is `/v1/environments/{id}`, where `{id}` identifies the environment, the template from which session containers are started.